**Q: Can I make Claude API responses feel faster without making the model any dumber?**

Yes, that is the purpose of the group of latency levers called request and display settings. It has three members: prompt caching, streaming and thinking display. Each one aims to shorten the wait, or at least the part of the wait that a person actually sees, while leaving what the model can do unchanged.

That separates them from trimming a prompt, which changes what Claude reads, and from lowering effort or changing models, which trade something away for speed. When nothing in your requirements or latency profile dictates a different order, try these three first. They still need a run through your eval, the test set you use to judge quality, before you keep them.